Coverage of async tools in Claude Managed Agents (beta, select models) extends to all three kinds of tool: built-in, MCP and custom. A call to any of them can be in progress while the agent continues with other work or replies to a message. Running this way doesn't remove a call's time limit, which still applies. Calls that run as MCP Tasks are the exception to that rule.